Two styles of updating a Claude Managed Agents agent were made available on July 22, 2026. In the guarded style, known as optimistic concurrency, the request fails with a 409 error if the version it states doesn't match. In the unconditional style, the change is applied without that comparison. What selects between them is the presence or absence of the optional `version` field in the update request.